**Exercise set: predict the configuration of the Python orchestration mode example**

Anthropic's orchestration mode example for the Claude API makes fan-out to parallel subagents the default for a session. Study this excerpt from its single Python file, then answer.

```python
client = anthropic.Anthropic()

MODEL = "claude-opus-5-6"
EFFORT = "xhigh"

REQUEST_TIMEOUT_SECONDS = 600
BASH_TIMEOUT_SECONDS = 60
TOOL_RESULT_MAX_CHARS = 8000
DOC_TEST_MODE = bool(os.environ.get("DOC_TEST_MODE"))
MAX_TOTAL_SUBTASKS = 2 if DOC_TEST_MODE else 200
MAX_SUBAGENT_TURNS = 1 if DOC_TEST_MODE else 15
MAX_MAIN_TURNS = 1 if DOC_TEST_MODE else 30
JOURNAL_PATH = os.environ.get("ORCH_JOURNAL") or "orchestration_journal.json"
```

1. Neither environment variable is set. What are the turn limits and the journal path?
2. A colleague exports `DOC_TEST_MODE`. What changes, and was it wise?
3. Which beta header does `EFFORT` require, and does the mode unlock a secret effort level?
4. `MODE_ENTER`, the system message sent mid-conversation to activate the mode, opens with "Orchestration mode is on: optimize for the most exhaustive, correct answer rather than the fastest one." Why does it not describe the quality patterns?

**Solutions**

1. The main loop allows 30 turns, a subagent allows 15, and the journal path is `orchestration_journal.json`.
2. Both loops drop to one turn and a call to Workflow, the tool that launches subagents, may queue only 2 subtasks, so the full orchestration is skipped. The switch exists for the automated docs harness, which checks that the file compiles and completes quickly. Leave it unset for your own runs.
3. It requires none, because the example sets effort at the top level of each request. `xhigh` is a documented value, and no hidden level lies above the documented ones.
4. The reminders are intentionally short. `MODE_ENTER` points the model to the Workflow tool's description for standing consent, granularity guidance and quality patterns. Sending it requires a model and platform that support mid-conversation system messages.